`tool_use`, `server_tool_use` and `mcp_tool_use` blocks do not carry their real input when a stream opens them, according to CLAUDE.md, the contributor guide for the Anthropic C# SDK. Each starts with an empty placeholder:

```
input: {}
```

The actual JSON follows as `input_json_delta` fragments, which code has to fold back into the block. If the stream stops early, those fragments may be truncated.